# Worked example: moving from `ignorePatterns` to deny rules in Claude Code

Priya maintains a web service whose repository has `.env` files, a `secrets` directory and `config/credentials.json`. Her Claude Code setup still relies on `ignorePatterns`. That configuration is deprecated, and the key that replaces it is `permissions.deny`, the list of tool uses Claude Code blocks.

**Step 1: write the rules.** Each rule is a string in the form `Tool(specifier)`. She also wants to block `curl` commands, so her settings.json gets five rules:

```json
{
  "permissions": {
    "deny": [
      "Read(./.env)",
      "Read(./.env.*)",
      "Read(./secrets/**)",
      "Read(./config/credentials.json)",
      "Bash(curl *)"
    ]
  }
}
```

**Step 2: work out the effect on the files.** Deny rules are intended for files with API keys, secrets or environment values, and they act on matching files in three ways. The files drop out of file discovery and search results. Reads of them are denied. The Edit and Write tools are blocked on those paths.

**Step 3: list the gaps.** Her repository includes a setup script that opens `config/credentials.json` on its own. If Claude runs that script, it can still reach the file unless the sandbox blocks it. The `curl` rule has a gap of a different kind. Claude Code matches a `Bash` deny rule against the command as Claude writes it, so `Bash(curl *)` catches a command written as `curl` with arguments but stops neither `/usr/bin/curl` nor `sh -c 'curl …'`.

**Step 4: decide on the sandbox.** Because of the setup script, Priya enables the sandbox to get OS-level enforcement of file access.